A Claude user who sees the tool names `reputation-check_link`, `reputation-check_phone` and `reputation-check_email`, along with `reputation-whois`, `reputation-report` and `reputation-scan_all`, is looking at a single plugin's complete tool set. Those six tools make up the Malwarebytes plugin in the Claude marketplace, whose tagline reads "Check links, phones, and emails for scams."